Resetting per-message effort is a required step when combinations are run in a measured latency search on a Claude API workload. A combination is a set of latency changes switched on together, and it runs on each configuration carried forward, where a configuration is a model, an effort level and a thinking setting. For every one of those configurations, per-message effort is set again using the levels that the configuration itself accepts. The values used on a previous configuration are not simply transferred.